`weather` is an example of a tool name that is too generic for a Claude API tool definition. The preferred form is a specific one such as `get_current_weather`, which states both the action and what is returned. The value goes in the definition's required `name` field:

```json
{
  "name": "get_current_weather",
  "description": "Get current weather for a location",
  "input_schema": {
    "type": "object",
    "properties": {
      "location": {
        "type": "string",
        "description": "City and state, e.g., San Francisco, CA"
      }
    },
    "required": ["location"]
  }
}
```

Other clear, descriptive names include `search_database` and `send_email`.